**Q: What problem is Claude Code's auto mode meant to solve?**

It addresses the tradeoff between speed and safety in agentic coding, as Anthropic described it in an August 7, 2026 article. One option is to review every command the agent runs. That keeps a human in the loop, but the oversight becomes the bottleneck once sessions stretch to hours or multiply in parallel. The other option is to skip permission checks entirely. That is faster, but it is also how prompt injection, scope drift and the occasional deleted production resource get through. Anthropic says auto mode, in which a classifier evaluates each action and blocks those that look potentially harmful, closes most of that gap. The claim is "most," not all of it.